After a refused Claude request is resent elsewhere, the new answer is usually produced without access to the reasoning that the first model had already done. The reason is that the second model typically can't read the first model's thinking. This is one of the considerations of refusal fallback, the practice of sending a request to another model when a safety classifier has declined it.